**I'm scripting a converter from setting keys to env var names for a self-hosted Claude Managed Agents server. Is the naming regular enough to automate?**

Yes. Start with `CMA_`, capitalize the key, and put two underscores wherever the key has a dot. Each dot marks a level of YAML nesting, so `server.addr` is the `addr` key inside the `server` section. Underscores already in the key stay as they are:

```
server.addr            -> CMA_SERVER__ADDR
server.shutdown_delay  -> CMA_SERVER__SHUTDOWN_DELAY
health.check_interval  -> CMA_HEALTH__CHECK_INTERVAL
```

Your script needs one exception. Most settings have a variable, but a setting labeled "File only" has none, so skip those keys and keep them in the YAML settings file.